An engineer at a legal-research startup wants Claude transcripts and review files kept in an S3 bucket inside her company's AWS account. She pastes the Terraform example from Anthropic's documentation into her repository and notices `o-xxxxxxxxxx` in the locals.

That placeholder is the reason the published copy must not be deployed: it stands in for Anthropic's AWS organization ID. The copy exists so that a team can review each role's policy. The deployable version of the Enterprise Frontier Safeguards (EFS) bucket setup for Terraform comes from the Claude Console.

Applied, the Console's file creates three kinds of thing: a single Amazon S3 bucket holding retained data, transcripts and review files; a KMS key that encrypts the bucket; and seven IAM roles through which Anthropic works with it. She can read the documentation copy in her code review, then deploy only what the Console hands her.